A museum's weekly agent, which updates exhibit audio scripts, occasionally fails to start. The alert the developer built says only "job failed", so every incident begins with guesswork.

Better detail is available from Claude Managed Agents (beta). A scheduled deployment starts sessions on a cron schedule and records each attempt as a deployment run. A failed run has `session_id: null` and an `error` whose `type` describes why session creation was rejected, along with a `message`. This excerpt shows the relevant fields:

```json
{
  "session_id": null,
  "error": {
    "type": "environment_archived_error",
    "message": "environment `env_01abc` is archived"
  }
}
```

Example types include `environment_archived_error`, `agent_archived_error` and `session_rate_limited_error`. The alert can branch on `error.type`, treating an archived resource differently from rate limiting, and include `error.message`, which in this example names the archived environment.